**`--tool-arg` in the MCP Inspector CLI**

`--tool-arg` is the MCP Inspector CLI flag that supplies one argument to a tool invoked with `--method tools/call`. Each use takes the form `key=value`, and the flag can be repeated. The type sent to the Model Context Protocol server is decided by the tool's input schema. In the command below, `<server>` stands for the server target, such as a stdio command, a URL with `--transport`, or `--config` with `--server`.

```bash
mcp-inspector --cli <server> --method tools/call --tool-name mytool \
  --tool-arg key=value --tool-arg count=1 --tool-arg 'options={"format":"json"}'
```